Grader disagreement is the root-cause bucket, in eval hill-climbing for a Claude-powered app, for failures that come from the scoring. It has two tells: the model's output looks correct to a reader but the grader marks it wrong, or the prompt and the rubric ask for different things. The fix is to correct the grader and then re-grade every variant, meaning each version tried so far, in place from stored outputs.